**Q: Where is a UI component defined in commerce-agents, and what does the definition hold?**

Each component in anthropics/commerce-agents has one spec, a `PresentationComponent`, found in `commerce_common/presentation.py` (in the repository, `commerce_common/` is `commerce-common/commerce_common/`). The spec names four things:

- the tool that the model calls to show the component;
- the `component` string that the host renders;
- the `payload_model` that validates the tool's arguments, kept in each role's `tools/presentation.py`;
- the `enrich` hook, which joins server-side facts onto the call, kept in each role's `enrichment.py` and collected in `PRESENTATION_COMPONENTS`.

The two roles are the shopping agent (`shopping-agent/core/shopping_agent/`) and the merchant agent (`merchant-agent/core/merchant_agent/`).